A freelance piano teacher has linked his Outlook.com address to Claude on the Pro plan. Claude finds messages from parents without trouble, but he sees no tools for sending a reply or adding a lesson to his calendar. Those actions belong to the write tools of Claude's Microsoft 365 connector, which draft and send email, manage calendar events, and create or update OneDrive files. With a personal Microsoft account (available on Free, Pro, Max, and Ultra plans), write tools are included and are on unless turned off, and no admin is involved. The fix is to check that they are turned on: click "Microsoft 365" and look under Tool permissions. Even with the tools on, attachments aren't supported, so Claude can't send, forward, or draft an email with sheet music attached.